# Code review: a team's Claude Code setup checked against 2.1.359

A pull request touches a team's Claude Code environment, hooks and tool restrictions. The reviewer's comments rely on Claude Code 2.1.359 (January 5, 2027).

**1. Temp folder**

```bash
export CLAUDE_CODE_TMPDIR="~/tmp"
```

The quotes leave the tilde unexpanded, so the value isn't a full path. Version 2.1.359 added a warning for when `CLAUDE_CODE_TMPDIR` or the system temp folder isn't a full path, with an unexpanded `~/tmp` as its example. Please change it:

```bash
export CLAUDE_CODE_TMPDIR="$HOME/tmp"
```

**2. Hook matcher**

One hook's matcher is only this name:

```
MultiEdit
```

That tool has been removed. The release added a `/status` warning for hooks whose matcher names only `MultiEdit`, so teammates on this version will see it. Please update the matcher.

**3. Plugin hook command**

```bash
npx example-formatter
```

The command gives no exact version. `claude plugin validate` gained a note for hooks that run `npx` this way. Pin the package, as in `npx example-formatter@1.2.3` (the name and version are placeholders), and run the validation again.

**4. `disallowedTools` list**

```
Write，Edit
```

The separator here is a Chinese-style comma, not an ASCII one. No change is needed for teammates on 2.1.359, which added support for Chinese, Japanese and Arabic commas in `disallowedTools` lists. Because support arrived in that version, ask everyone to check `claude --version` before the team relies on it.